**A customer asked for pricing at 100, 500 and 1,000 pieces. Can the Claude for Manufacturing intake skill boil that down to one average quantity to keep things tidy?**

It is told not to. The `customer-inquiry-intake` skill in Anthropic's Claude for Manufacturing plugin instructs Claude: "Never average a range or a set of price breaks." The reason is that setup cost amortizes across quantity, meaning it is spread over the pieces in the run. The skill's registers reference calls this the entire reason unit price drops with volume and the reason quantity breaks exist at all. It uses those same three numbers as its example: averaging 100, 500 and 1,000 into 533 destroys the thing that `quote-build`, the downstream quoting skill, is for. The same rule covers a quantity that the customer gives as a range.